Hannah maintains a shared repository and prefers that results from Claude Code sessions stay in files under version control. Each time a teammate starts work, she reminds them not to have output published as a web page.

A setting replaces the reminder. Claude Code's Artifact tool publishes session output as a private web page on claude.ai, and the Boolean key `enableArtifact` set to `false` turns that tool off for every session the settings file applies to. Hannah adds it to the project's `.claude/settings.json`:

```json
{
  "enableArtifact": false
}
```

The key is accepted in user, project, local and managed settings alike. By default it is unset, and then whether the Artifact tool is offered follows the account's availability. No other settings file can turn the tool back on after a `false`.